MCP tunnels open their connections from your side. A tunnel gives Claude a path to a private Model Context Protocol (MCP) server, and each of the tunnel's connections starts inside your own network. As a result, your firewall doesn't need inbound rules for Claude to reach the server. Claude Enterprise has MCP tunnels available, and Claude Platform has them in research preview.